Subscribers to a consumer-electronics buying guide ask its assistant about gadgets announced in late 2025, and the developer wants to know how far Claude Sonnet 4.6 can be trusted on that period without extra material. She has seen two dates for the model and is unsure which one counts.

Claude Sonnet 4.6 has a reliable knowledge cutoff of August 2025 and a training data cutoff of January 2026. The reliable knowledge cutoff is the date through which the model's knowledge is most extensive and reliable, so August 2025 is the line to plan around. A product launched in November 2025 falls before the training data cutoff but after the reliable one. For such products she can put current spec sheets into the prompt. The current Sonnet model, Claude Sonnet 5.6, has a knowledge cutoff of October 2026.